Meetings worth searching for brand material include customer-facing calls, strategy and brand planning sessions, meetings attended by marketing leads or executives, and recurring series like a weekly brand sync. The search terms for finding related meetings are "brand", "positioning" and "messaging". If both meeting notes and Gong sales call transcripts are available, the two are cross-referenced. These are the Granola search patterns in the discover-brand skill, part of the Brand Voice plugin by Tribe AI for Claude Cowork.